`cloud_recording:update:recover_meeting_recordings` is the granular OAuth scope for the Zoom endpoint "Recover meeting recordings", according to the granular scopes reference in the partner-built Zoom plugin of Anthropic's knowledge-work-plugins repository. The endpoint "Recover a single recording" uses `cloud_recording:update:recover_single_recording` instead. Both recovery scopes use the `update` action, and both are also listed with `:admin` and `:master` variants, as in `cloud_recording:update:recover_single_recording:master`.